**freee plugin: example uses by product**

The freee plugin's listing in the Claude marketplace pairs each of five freee products with an example task:

- freee Accounting: generate financial reports
- freee HR: calculate complex payroll allowances
- freee Invoicing: import spreadsheet-based estimates
- freee Sales: compute client margins
- freee Project Management: log work hours

According to the listing, a user does each of these by describing what they need in conversation with Claude.